Which workspaces are in scope? How does protected health information (PHI) stay out? Which steps can be reversed, and what else does each one alter? Where should the bucket go, at what cost, and who needs to be involved? A team answers these questions before touching the Claude Console, because some of the choices can't be taken back afterward. Together they form the planning stage for Enterprise Frontier Safeguards (EFS), a beta on Claude Platform.